**The `workflows` setting and existing Managed Agents sessions**

The `workflows` setting in an agent's `multiagent` block controls dynamic workflows, in which the agent writes a program that runs many agents in the background. In Claude Managed Agents (beta header `managed-agents-2026-04-01`), a session copies this setting at the moment it is created. Updating the agent afterward doesn't change a session that already exists, whether the update enables or disables workflows. The setting is part of the `multiagent_20261001` type, which isn't available on Amazon Bedrock.